`cma-dispatcher serve`, the Claude Managed Agents dispatch loop for Kubernetes, lists every SandboxClaim labeled `anthropic.com/session-id` at startup and deletes those whose session the API reports terminated or missing. It resumes the rest from where the previous process left them. Only the pod that received the claim's last recorded handoff (delivery of a work item) can be running the session's work. If that pod's worker has exited, the sandbox is suspended; if the worker is still running, the pod is watched. Any other claim is watched as awaiting the session's next pod.